A founder whose company sells in Europe asks his lawyer for a one-word answer: under the EU's AI law, are we the maker or the user? The company sells its own AI product and also runs a purchased one internally.

According to the cold-start-interview skill of the ai-governance-legal plugin, in Anthropic's claude-for-legal repository, there is no single company-wide answer. If a company's jurisdiction footprint includes the EU, its EU AI Act role (provider, deployer, importer, distributor, authorized representative or product manufacturer) and its risk tier are assessed for each AI system separately. One company might be deployer of one system and provider of another. For that reason the skill does not assign a company-level role; it sets up a system inventory, so each system is classified individually. The plugin's outputs are drafts for attorney review.